The lone IT administrator at a community theater has a mixed to-do list: pull seat numbers out of messy text, run a backup on certain days, and fetch nested show and cast data for the website. She would like to try options visually before committing to any of them.

The data-explorer template in the Playground plugin for Claude Code lists example topics that line up with her tasks. A playground is a self-contained HTML file with controls, a live preview and a prompt to copy back into Claude.

For the text matching, there is a regex builder with sample strings, match groups and live highlight. For the timed backup, there is a cron schedule builder with a visual timeline, an interval and day toggles. For the nested data, if it is served through GraphQL, there is a GraphQL query builder with type selection, a field picker and nested resolvers.